**New to this. My knowledge base needs its own API key. Where do I put it so the workshop tool can read it, and do I need extra loading code?**

Put it in the `.env` file of the Claude Agent SDK workshop project, which is where secrets are kept. Add the new key next to the existing `ANTHROPIC_API_KEY`:

```
ANTHROPIC_API_KEY=sk-ant-...
KB_API_KEY=your-kb-key
```

In your Python tool code, read it with `os.environ["KB_API_KEY"]`. You don't need to write any loading code, because the `load_dotenv()` call in the workshop's `agent_base.py` picks up everything in `.env`. The workshop's real-API version of `search_knowledge_base` uses the value in a request header: `headers={"Authorization": f"Bearer {os.environ['KB_API_KEY']}"}`.